# An approved `ANTHROPIC_API_KEY` takes precedence over the Claude Code login

An approved `ANTHROPIC_API_KEY` is Claude Code's active credential when `/status` shows an `API key` row that isn't marked as not in use. The key takes precedence over the login, so `/login` doesn't fix a `401 Invalid authentication credentials` error. Rotate the key in the Claude Console, or fall back to the subscription by removing the variable:

```bash
unset ANTHROPIC_API_KEY
```

In PowerShell:

```powershell
Remove-Item Env:ANTHROPIC_API_KEY
```